# Pre-launch checklist: a live activity feed for a Claude tool-using agent

Use this list before shipping an interface that displays a streamed Messages API response while Claude thinks and calls tools.

**Status text**

- [ ] The thinking display setting, which decides what text `thinking_delta` events carry, was chosen deliberately. Two beta values suit a feed. With `"titles"`, the deltas hold short titles that say what Claude is working on, never more than one per delta. With `"updates"`, they hold only the progress updates that some models write between tool calls.
- [ ] The team has accepted that both values are in beta, and that only some models write the updates.
- [ ] Empty rows are filtered out. Under `"updates"` or `"omitted"`, a thinking block containing reasoning emits at least one `thinking_delta` with an empty `thinking` string and then its signature. Blocks with text can begin with empty deltas as well.

**Tool arguments**

- [ ] Gaps are not shown as failures. The API's default is to buffer each key and value of a tool's `input` until complete and then send it as multiple `content_block_delta` events of chunked partial JSON, so pauses might occur.
- [ ] Argument previews use a suitable parser: a partial JSON library such as Pydantic, or the SDK's streaming helpers. In Python and TypeScript, those helpers expose the parsed `input` incrementally.

**Tool execution**

- [ ] Tools run only when the stop reason is `tool_use`.
- [ ] The feed finishes cleanly if a `tool_use` block stays open. Such a block gets no `content_block_stop` event, and nothing that is a content block comes after it.